Ines runs `claude -p` with `--environment` in a checkout from her company's git server and gets `requires a git source, but no GitHub remote was detected`. Her project sits in a subgroup, so its path reads `platform/payments/ledger`.

That command starts a session in a Claude Code self-hosted environment, available in public beta on Team and Enterprise plans. Repositories outside GitHub work, but the checkout's `origin` remote must meet two conditions, and this error appears when it doesn't:

- **Host:** a domain name such as `git.example.com`, or an SSH alias for one. An alias requires Claude Code v2.1.329 or later.
- **Path:** the form `<owner>/<name>`. A nested path such as `group/subgroup/name` doesn't pass.

Ines's three-part path is the cause. A repository at `git.example.com` with the path `payments/ledger` would fit both conditions.